**Q: Thinking settings in Anthropic's August 2026 rerun of its first browser prompt injection eval: same as November 2025?**

No. The results in Anthropic's November 2025 blog post were run without extended thinking enabled. For the results reported with the Claude in Chrome general availability announcement in August 2026, Anthropic used thinking-enabled runs, because thinking cannot be disabled for Claude Fable 5. The setting also differed by model. Claude Opus 4.5 ran with extended thinking, since it does not support adaptive thinking, which Anthropic called its newer default. Claude Sonnet 5, Claude Opus 5 and Claude Fable 5 ran with adaptive thinking at medium effort as the default.